`createAccount` and `addAccountContact` are the two POST operations in the Account Management tag of the Zoom Commerce API, as listed in the Zoom plugin's Commerce reference (anthropics/knowledge-work-plugins).

```
POST /commerce/account
POST /commerce/account/{accountKey}/contacts
```

The first, `createAccount`, creates an end customer account. The second, `addAccountContact`, adds contacts to an existing end customer or to your own account.